A craft brewery's developer built a tasting-note writer on Claude Platform without ever creating a workspace for it. Coworkers who try out prompts don't pick one either. The organization retains no prompts or responses, and now she wants the brewery's own encryption key on the tasting-note traffic.

The default workspace is the risky place to attach it. In a legacy zero data retention (Legacy ZDR) organization, a customer-managed encryption key (CMEK) goes on a workspace switched to Standard data retention (30 days). If that is the default workspace, retention there can't be turned off afterward, even for requests from people who didn't choose a workspace, such as her coworkers. She can put the tasting-note writer in a different workspace, then switch that one and attach the key there. The remaining workspaces, the default among them, keep Legacy ZDR.